**Where do I check whether my Claude model has `xhigh` and `max` before I script a comparison?**

Look at the Effort page of the Claude Platform documentation, which lists the models that support `max` and `xhigh`. Effort sets how many tokens Claude spends on a response, and the available levels differ by model, so not every model has all five of `low`, `medium`, `high`, `xhigh` and `max`.

Anthropic's Python comparison loops over the full set:

```python
for effort in ("low", "medium", "high", "xhigh", "max"):
```

Take out of that tuple any level your model lacks before you run the loop. Repeat the check when you point the script at another Claude model.